A research lab's overnight batch of Claude API calls ran far past the ceiling the lab manager believed was in place for that workspace. She wants to find out whether the ceiling was taken away.

The Compliance API activity feed answers that. Deleting a workspace-level API spend limit produces a `workspace_spend_limit_deleted` activity in `GET /v1/compliance/activities`.

```bash
curl -g "https://api.anthropic.com/v1/compliance/activities?activity_types[]=workspace_spend_limit_deleted" \
    -H 'anthropic-version: 2026-10-21' \
    -H "Authorization: Bearer $ANTHROPIC_COMPLIANCE_API_KEY"
```

She searches the results for the lab's `workspace_id`. The activity can also include `request_source`, `spend_limit_id` and `tagged_spend_limit_id`; all four fields are optional and nullable. Before concluding that no deletion occurred, she must page until `has_more` is `false`, since a page can hold fewer than `limit` activities while more remain.